Covered content, in Claude Platform's Access Transparency feature, is prompt and response content sent through the Claude Messages API or Claude Code sessions. Human views of it by Anthropic personnel are recorded. Two lists narrow the definition. The APIs and features in scope are the ones that zero data retention (ZDR) covers, marked as ZDR eligible in the feature eligibility table. The products and platforms in scope are only those that the Surface eligibility table lists as covered. The feature's stated exclusions also apply.